# How to build a support chat on a message thread with safe retries (Anthropic TypeScript SDK)

Message threads are a beta feature that stores the conversation on the server, so a request sends the new messages rather than the full history.

**1. Create the thread.** Give `client.beta.messages.thread(...)` the params you would give `create()`. It sends nothing until the first turn.

```ts
const thread = client.beta.messages.thread({
  model: 'claude-sonnet-5-6',
  max_tokens: 1024,
  system: 'You are a support agent for Acme.',
});
```

**2. Decide where credentials and MCP servers go.** If you will call `thread.toolRunner()`, which runs the tool loop over the thread, or if you might resume a stopped reply by hand, set them on the thread and not per call. A runner that resumes a call sends the tool results without that call's values.

**3. Send each turn and check `thread.messages` on failure.**

```ts
const msg = { role: 'user', content: "My order #4821 hasn't arrived." } as const;
const before = thread.messages.length;

try {
  await thread.send(msg);
} catch {
  if (thread.messages.length > before) {
    await thread.send(); // the thread kept the message
  } else {
    await thread.send(msg); // make the same call again
  }
}
```

A longer `thread.messages` means the thread kept your message, and sending it again would repeat it, so the retry carries no messages. When the array did not grow, repeat the original call. The same test applies when `thread.stream()` fails.

**4. Repeat any per-call values.** Pass them again after any failed call or broken stream, and also when you pass a resumption token or disable resumption.